The Claude API token counting endpoint, `messages/count_tokens`, supports two kinds of tools in a request: client tools and the advisor tool. The advisor tool is the single server tool that it accepts. Every other server tool, such as web search, web fetch, code execution and tool search, makes the endpoint return an `invalid_request_error`. This limit belongs to token counting, since the Messages API accepts those same server tools.